Oleg is planning a large cleanup of an old codebase and doubts an AI agent can stay on track for more than a few minutes. He wants to know how long one can really keep going unattended.

Anthropic's FAQ on agentic coding says tools like Claude Code can work for extended periods while maintaining context and building on previous work. As evidence, it cites Rakuten's seven-hour autonomous refactoring session, which Anthropic says demonstrates sustained technical work without human intervention. The FAQ attaches a condition: the duration depends on task complexity and project requirements. Oleg should therefore read the seven hours as one company's demonstrated session, not as a fixed limit or a promise, and expect the length of his own run to follow from how complex his cleanup is and what his project requires.